**I run a small shop and I'm new to all this. If I connect Melio to Claude, what sort of things can I actually ask it? Do I need to learn special commands?**

You ask in plain language. Once the Melio plugin from the Claude marketplace is connected, you can find out which bills are coming due, what you have already paid and who received it, and which payments are still waiting for approval. Questions such as "What bills do I have coming due?", "Who have I paid, and how much?" or "Are any payments waiting for approval?" cover those three areas. Melio is the bill-payment service for U.S. small businesses and accounting firms whose account the plugin links to Claude.